**Q: I'm new to building on Zoom chat. Does the Zoom plugin for Claude assume I'm making a bot, or can I post messages as myself?**

It covers both. The Zoom Team Chat skill, `build-zoom-team-chat-app`, belongs to the partner-built Zoom plugin in the anthropics/knowledge-work-plugins GitHub repository, and it offers two quick-start paths. Path 1 is the Team Chat API, for sending messages as a user account. Path 2 is the Chatbot API, for building interactive chatbots with rich messages.

Posting as yourself means Path 1. The skill warns that the two integration types are not interchangeable: if you choose the wrong one early, the authentication, scopes and endpoints all mismatch and the implementation fails.